**How does Claude know which conversation to answer when my Claude Code channel forwards a message? Do I have to explain that somewhere?**

You explain it in the `instructions` string of the `Server` constructor. A Claude Code channel (research preview) is an MCP server that pushes events into a session. The TypeScript `webhook.ts` example uses this text:

```ts
instructions:
  'Messages arrive as <channel source="webhook" chat_id="...">. ' +
  'Reply with the reply tool, passing the chat_id from the tag.',
```

The first sentence describes the tag that wraps each inbound message, including its `chat_id` attribute. The second points Claude to the server's `reply` tool and says to take the `chat_id` value from that tag and pass it along.